The deal-team-summary skill in Anthropic's corporate-legal plugin (repository anthropics/claude-for-legal) states its purpose directly: "The deal lead doesn't read 200 findings." According to the skill, a deal lead reads three things, namely what is material, what changed since the last brief, and what needs a decision. Its job is therefore to compress the output of M&A diligence to the level that suits the person reading the brief.